**Briefing: what Code Modernization failure counts show and miss**

*How failures are recorded.* The Code Modernization plugin for Claude Code reports problems as numeric codes through small hooks that run on events. When a tool call errors or a model call ends a turn, the text of the failure is read on the user's machine and matched to one code from a fixed list that includes python missing, blocked by a permission rule, timed out, file not found and rate limit. The code alone is sent, no more than once per kind per session, and only where the plugin is in use or the failing command names it. An error in one of the plugin's own scripts is reported as an error kind and a line number, never as its message.

*When python is the problem.* Python cannot report its own absence. The small shell script that starts the hooks therefore reports in numbers when python is missing, is the Windows Store placeholder, is too old or crashes. When the script finds a working `python` or `py` launcher, it uses that instead.

*Machines where no command is typed.* At the start of a session, once per plugin version on each machine, the plugin sends its operating system, python and path numbers, so these machines are still counted once. This is the only number sent without anyone using the plugin.

*What stays invisible.* The plugin's README describes its failure rates as "a floor, not a total." A machine whose shell cannot start the hooks at all, such as Windows without Git Bash, sends nothing. Neither does a machine that never starts a session with the plugin enabled. The README advises reading the rates next to install counts and Claude Code's own hook-failure events.